**Q: Some of my Claude Code API error events have no HTTP status at all. Is my pipeline dropping fields?**

Probably not. On the OpenTelemetry event `claude_code.api_error`, which Claude Code logs when a request to Claude fails, `status_code` holds the HTTP status code as a number. Not every failure is an HTTP error, though. For non-HTTP errors, such as a connection failure, Claude Code leaves `status_code` out, so your queries should treat it as optional. The `error` attribute holds the error message.

The `attempt` attribute is also easy to misread. It reports how many attempts were made, and the initial request counts as one of them. It isn't a count of retries alone.